# How to limit and filter an External Storage listing in Terraform

The `anthropic_beta_external_storages` data source of the Anthropic Terraform provider (`anthropics/anthropic`, public beta) returns External Storage entries in its read-only `items` list. It has no required arguments. These steps use its three optional ones, `max_items`, `user_profile_ids` and `betas`.

**1. Decide how many entries to fetch.** Set `max_items`, a Number, to the maximum that you want. Leaving it out or setting it to 0 fetches all items.

**2. Filter by user profile if you need to.** `user_profile_ids` takes a list of strings and returns only storage bound to one of those user profile IDs, which have the form `uprof_...`. The list holds at most 10 entries, and repeated values count toward that limit. To match storage that is bound to no user profile, include an empty entry. Passing an empty list has a different effect, because it matches nothing.

**3. Add beta header values only if you need extra ones.** The data source always sends `efs-2026-10-01` in the `anthropic-beta` header. Values in its `betas` list of strings are sent in addition to that one and to the `betas` set on the provider.

This configuration fetches up to 20 entries that are either bound to one profile or bound to none. Replace `uprof_...` with a real ID.

```hcl
data "anthropic_beta_external_storages" "selected" {
  max_items        = 20
  user_profile_ids = ["uprof_...", ""]
}

output "storage_ids" {
  value = data.anthropic_beta_external_storages.selected.items[*].id
}
```